**The `tunnel-domain` value in the `mcp-tunnel` Secret**

In a Helm deployment of MCP Tunnels (private beta), the Kubernetes Secret `mcp-tunnel` holds a `tunnel-domain` key. The chart's setup Job writes it there during installation. You need this domain when configuring MCP servers in Claude. With the chart installed in the `mcp-tunnel` namespace, this command reads the value and decodes it from base64:

```shell
kubectl get secret mcp-tunnel -n mcp-tunnel \
-o jsonpath='{.data.tunnel-domain}' | base64 -d
```